**Q: I've run plenty of Managed Agents sessions the two-call way, create and then send. Is there a one-call version? Also, can I try another model for a single run without cutting a new agent version?**

Both are options on the Claude Managed Agents session-create body (`POST /v1/sessions`). The `initial_events` field takes up to 50 `user.message` or `user.define_outcome` events. With it, the session is created already `running`, and no separate send is needed.

For the one-off change, pass `agent` in its override form:

```json
{"type":"agent_with_overrides","id":"...","model":{...}}
```

This form can swap `model`, `system`, `tools`, `mcp_servers` or `skills`. The swap applies to that one session and does not create a new version of the agent.